**Personal-connector tasks in Claude Tag: who directs the work**

A personal-connector task is a request a member makes in a Slack channel that Claude carries out with tools from that member's own claude.ai account, such as their calendar or email. While it works on such a task, Claude in Slack (Claude Tag) is designed to take direction from the member who asked. Other people can still post in the thread. Their messages reach Claude as information about the task, and they don't count as instructions.